**Acceptable below-level scaffolds in `k12-lesson-differentiation`**

The social studies reference of Anthropic's `k12-lesson-differentiation` skill lists supports that are acceptable for students below proficiency level. They include:

- Sentence supports for historical/civic analysis: "This source shows ___ because ___. This matters because ___."
- Tiered texts, which vary reading complexity while the topic, essential question and questions stay the same across tiers.
- Visual primary sources (photographs, maps, political cartoons) as concrete entry points before text-based sources.
- Graphic organizers matched to the thinking type.
- A reduced source set with an explicit transfer step to a second source.